An agent built with the Claude Agent SDK or run on Claude Managed Agents can be paid for from a subscription's monthly allowance, while a Claude Code session can't. Direct Claude API requests and the Claude Console playground are on the payable side. Extra usage in the Claude apps is on the other side, along with every cloud platform, whether or not the Claude Console is used with it. That dividing line defines the API credits included with Claude Max, Ultra, and Team plans, which are spendable only on the Claude Platform.